**The Links-section bullet for Cargo ownership verification**

A simple bullet in the README's Links section is the recommended way to carry the `mcp-name:` token for a Cargo (Rust) package in the MCP Registry, which is in preview. The registry reads this token to verify ownership, and the server name in it must match the name in `server.json`. A bullet is ordinary visible markdown, so it survives the crates.io rendering that removes HTML comments.

```markdown
- MCP Registry name: `mcp-name: io.github.username/widget-mcp`
```